Finding misuse that shows up only as a pattern over many requests takes more than Claude's real-time classifiers, which check requests individually. Anthropic therefore uses a second defensive layer that looks across requests. For customers of Enterprise Frontier Safeguards, Anthropic runs this layer while storing none of their data, because everything it analyzes sits on customer-controlled infrastructure. Anthropic calls this layer automated safety monitoring.